A student teacher walks between lab groups with a clipboard and loses track of whether she is watching for a skill, a piece of content or a big-picture concept. The `k12-lesson-plan-creation` skill in Anthropic's anthropics/k12-teacher-skills repository plans for this in the observation template of a science lesson. A look-for names a specific student behavior, why it matters for the three-dimensional standard, and what the teacher should do. In the observation template, the skill has each look-for prefixed with its dimension, so that the teacher can see which one they are watching for. The three dimensions are the Science and Engineering Practice, the Disciplinary Core Idea and the Crosscutting Concept. The start of each line tells her which of the three it concerns.